Hermoso SEO & AI Search is a plugin listed in the Claude marketplace. Its stated aim has two parts: getting a website found in search engines, and getting it named in AI answers, meaning the responses that AI assistants give to people's questions. The work is done from within Claude. The listing describes tasks that serve both aims, including page audits, keyword research, writing briefs and blog posts, and submitting pages to Google, Bing and IndexNow.